**Q: Why bother having one agent write something and a different agent review it? It feels like one agent could just do both jobs.**

Anthropic's article "Common workflow patterns for AI agents—and when to use them" (March 5, 2026) calls the reason the key insight behind evaluator-optimizer workflows: generation and evaluation are different cognitive tasks. In this pattern one agent generates content, another judges it against criteria, and the first revises based on the feedback. Splitting the two roles lets each agent specialize. The generator can concentrate on producing the content, while the evaluator concentrates on applying quality criteria consistently.